**Q: What does build-connector pass when it turns on a Zapier action?**

The build-connector skill in Anthropic's small-business plugin calls `enable_zapier_action` with three things. The first is `selected_api`, the app identifier copied verbatim from `discover_zapier_actions`. The second is the specific action chosen to fit the approved scope. The third is `app_display_name`, which makes confirmations show a readable name such as "Gmail" and never a raw API ID like `GoogleMailV2CLIAPI`. Naming the action matters, because the skill warns that an enable call with no action named turns on every action the app has.